# Setup checklist: from a missing repository to the first review

This checklist is for an Owner or Claude Ship admin who is setting up Code Review, the Claude Code feature that reviews GitHub pull requests. A started review appears as a check run named **Claude Code Review** on the pull request.

## The repository isn't in the Add a repository dialog

- [ ] Search for the repository by name before trying anything else. The dialog loads only part of a long list.
- [ ] If the search doesn't find it, check app access. A repository is listed only when the Claude GitHub App can access it.
- [ ] Click **Install GitHub App** and give the app access to the repository. When no repositories are listed, this is a button in the dialog. Otherwise, it sits at the bottom of the dialog's GitHub organization filter menu.

## The test pull request shows no check run

- [ ] Open **Organization settings > Claude Ship**.
- [ ] Confirm that the switch under **Review** is on.
- [ ] Confirm that the repository appears under **Repositories**.
- [ ] Confirm that the Claude GitHub App has access to the repository.
- [ ] Take the step that matches how the repository's reviews start:

| Repository setting | Action on the test pull request |
| :- | :- |
| Automatic reviews | If it is a draft, mark it ready for review |
| **Manual (@claude review)** | Comment `@claude review` to start the first review |

A check run titled **Code review queued...** or **Code review in progress...** shows that a review is waiting to start or running.